**I assumed one conversation equals one sandbox. Does Claude's code execution environment follow the message history automatically?**

It doesn't. The container, the sandbox where Claude's code execution tool runs commands and keeps files, is chosen per request. By default each Messages API request that uses the tool gets a new container, so resending earlier messages isn't enough to return to the previous one.

To keep working in the same environment, use container reuse. A response that used code execution has a top-level `container` object with an `id`; store that ID and pass it back with the next request. This is also how you recover a file that Claude wrote outside its output directory: reuse the container and ask Claude to copy the file into `$OUTPUT_DIR`.